**Is the Skills beta flag the only one to send?**

*Question:* I've used beta features before and usually pass one flag per call. For generating Excel or PowerPoint files with Claude Skills, I planned to send only the Skills one. What does Anthropic's finance example send?

*Answer:* It sends three. The Claude Cookbook notebook "Claude Skills for financial applications" (October 15, 2025) passes them through the `betas` parameter of `client.beta.messages.create` in the Anthropic Python SDK:

```python
betas=[
    "code-execution-2025-08-25",
    "files-api-2025-04-14",
    "skills-2025-10-02",
]
```

To match the notebook, include `code-execution-2025-08-25` and `files-api-2025-04-14` as well as `skills-2025-10-02`. The same request lists the Skills in `container={"skills": skills}`, declares the code execution tool with `tools=[{"type": "code_execution_20250825", "name": "code_execution"}]`, and uses the model `claude-sonnet-5-5`.